Suppose a participant becomes a prisoner while a clinical trial is under way. The trial was not aimed at prisoners, yet the regulations protecting vulnerable populations still apply, because membership of any participant in a designated population is enough to bring them into force. This example and the rule behind it appear in "Strategies for Recruitment and Retention," Section 5.5 of the NIH/FDA clinical trial protocol template included in Anthropic's Clinical Trial Protocol skill.